Before a renewal call, an account manager wants to know what his contact has done lately and which pages she has read, without his own team's emails and calls mixed in.

The contact-research skill in the Common Room plugin reads properties suited to that. The Contact property `recentActivities` holds the contact's own activities, newest first, and not those of the user's team. When a set window is needed, the skill has Claude query Activity with `contactId`, `activityTime` and `activityIsUserInitiated` true; the default window is the last 60 days. Website behaviour comes from two more properties covering the last 12 weeks: `recentWebVisitsNumber` gives the visit total, and `recentWebPages` gives the top 5 pages.